**Q: My SSH remote session in Claude Desktop failed with "Check your network or VPN and try again, or quit and reopen Claude." Does this mean my server is unreachable?**

The card points to a different cause: Claude Desktop's configuration, which comes from the Enterprise Admin Console or a bootstrap server, hasn't loaded. Because of that, the app used its built-in SSH client, and the host you're connecting to needs the device's OpenSSH client. It is one of the cards for the error "Host needs the OpenSSH client".

Follow the steps in the title. Check your network or VPN and try the connection again, or quit and reopen Claude Desktop.